Infra markers are signs in an eval transcript that infrastructure caused the result: retries exhausted, stall ceilings, empty outputs. They matter in `/claude-api hillclimb` because some harnesses record an infrastructure failure as a score of zero and raise no error. A zero-scored case that carries one of these markers belongs in the harness / infra bucket, alongside cases that errored outright. The rule for handling such scored-in zeros has to be settled before scores of the Claude-powered app's variants are compared.